**Does thinking block clearing still work when thinking is turned off? What about `block_binding`?**

Neither works. A Claude Messages API request with thinking off returns a 400 error if it uses thinking block clearing, and it returns a 400 error if it includes the `block_binding` field of preserved thinking. Thinking off here means `thinking.type` set to `"disabled"`, as on Claude Haiku 5.5 and Claude Opus 5, or to `"between_tools"`, as on Claude Sonnet 5.5. If a shared request builder adds either feature by default, remove it for the no-thinking path. With a thinking-off value, `thinking` also takes no field other than `type`:

```python
thinking={"type": "disabled"}
```